**Fewer abandoned sign-ups when people add a connector in Claude**

Asking a new user to create a separate login is a point where sign-ups drop off. A single flow avoids that step: the person discovers an MCP connector in Claude, for example in the directory or through a chat suggestion, signs up with their Claude account, connects, and ends up back in Claude. That makes Claude users into the developer's users, and the one login carries over to the developer's app or website. Developers get this flow by adding Claude as a sign-in option, a beta feature for remote connectors with a Verified listing.